SonarQube is a plugin listed in the Claude plugin marketplace and made by SonarSource. Its stated job is to "automatically enforce SonarQube code quality and security in the agent coding loop." The checks therefore apply while Claude is working as a coding agent and producing code. To use the plugin, a team needs a SonarQube instance, which can be Server, Cloud or Community Build.